**Changing direction halfway through**

Twenty minutes after asking Claude Cowork to compile a donor report, Ben, a nonprofit fundraiser, realizes on his way to lunch that he gave the wrong fiscal year. Cowork, available on paid Claude plans, lets him fix this without starting over. He can open the same session on another surface, such as the Claude mobile app, to monitor progress, answer Claude's questions, or redirect the work, and he can course-correct or add direction mid-task. While it runs, progress indicators show what Claude is doing at each step, and Claude surfaces its reasoning and approach so he can follow along. On complex tasks, Claude may coordinate multiple sub-agents working simultaneously. Tasks can run for extended periods depending on complexity, so once the year is corrected Ben can step away and return when Claude finishes.